**Which type covers the names sent in the `anthropic-beta` header**

A Claude API request can carry beta names in its `anthropic-beta` header. Listed names include `computer-use-2024-10-22`, `computer-use-2025-01-24` and `output-128k-2025-02-19`, and the list continues with 54 more. Besides those listed values, a string is also accepted. In the Claude API's Beta reference, the type that describes all of these permitted values is called `AnthropicBeta`. Anthropic's separate Beta headers page explains how to send the names and where to find the one a feature needs.